Developers working on AWS, Google Cloud, or Microsoft Foundry can reach the same high-volume, latency-focused model that Anthropic offers on the Claude API. On AWS, the options are Amazon Bedrock, Amazon Bedrock (bedrock-runtime), and Claude Platform on AWS. Claude Models on Google Cloud comes in both a Google managed and an Anthropic managed form, and each one carries the model. Together with Microsoft Foundry and the Claude API, these make up the seven platforms that serve Claude Haiku 5.5.